**Since this lives under the beta reference, I figured I must send version and beta headers to add a service account to a workspace. Right?**

Both of those headers are optional on this call. The Claude API's Create Service Account Workspace Member endpoint, `POST /v1/organizations/workspaces/{workspace_id}/service_accounts`, accepts `anthropic-version`, which is a string, and `anthropic-beta`, which is an array of `AnthropicBeta` values. Neither is marked as required.

If you do send the version header from curl, it looks like this:

```bash
-H 'anthropic-version: 2026-10-21'
```

What the endpoint does insist on is the credential. It requires an OAuth access token with the `org:admin` scope, obtained from `ant auth login --scope org:admin` or a workload identity federation rule, and it does not accept Admin API keys.